**Q: I'm new to the Litigation Counsel plugin in anthropics/claude-for-legal. When logging an update, how do I tell Procedural, Discovery and Substantive events apart?**

The `matter-update` skill in the litigation-legal plugin describes each of those event types by what it covers. Procedural events are a motion filed or received, an order issued, a hearing held or a deadline set. Discovery events are a production made or received, depositions taken or a subpoena served. Substantive events are new facts, a key document surfacing or a ruling on the merits. By those definitions, a hearing that took place is Procedural, a deposition that was taken is Discovery, and a merits ruling is Substantive. These are three of the skill's seven categories.